**Java dev here. Which package has the params for organization admin calls, and how do I walk through all the members?**

Parameter classes for the Admin API, the Claude Platform API that manages your Anthropic organization, are builders from `com.anthropic.models.beta.organization.*`. For the member list, build a `UserListParams`, pass it to `list`, and iterate over `.autoPager()`:

```java
var params = UserListParams.builder().limit(10).build();
for (var user : client.beta().organization().users().list(params).autoPager()) { /* ... */ }
```

Every step of the accessor in the Java SDK is a method call: `beta()`, `organization()`, `users()`. The `autoPager()` call is what makes the loop span pages, fetching the next batch of members whenever the current one is used up. You need an SDK release from August 26, 2026 or later for these accessors.